A regional airline's archive job marks a conversation as finished once its last-modified time has stood still for seven days, and never reads it again. For Claude Duet, that rule can freeze a record too early.

The Compliance API returns Claude Duet sessions, in beta, to Claude Enterprise organizations through the remote session endpoints, with `product_surface` set to `claude_duet`. Such a session can gain messages without its `updated_at` changing, so an unchanged timestamp does not show that the stored transcript is current.

The job should exempt `claude_duet` sessions from the freeze and refetch their transcripts periodically, using a Compliance Access Key with the `read:compliance_user_data` scope:

```bash
curl --fail-with-body -sS \
  "https://api.anthropic.com/v1/compliance/apps/sessions/remote/$SESSION_ID/messages" \
  -H "x-api-key: $ANTHROPIC_COMPLIANCE_ACCESS_KEY" \
  -H "anthropic-version: 2026-10-21"
```

Each refetch follows `next_page` until it is `null`.